**Step one of stopping a workload authorization grant**

Workload authorization grant access (beta, self-hosted Claude Managed Agents) is stopped first on the agent definition. Remove the MCP server's entries and toolsets from the agent, and from each subagent that any of the agent's versions lists. From then on, new calls under the grant fail. A call that is already running can still finish. Further steps at the authorization server and a restart of the servers follow.